The designer of a murder-mystery chat game wants a "story so far" panel for players. The culprit's name sits in the system prompt as a secret. Since the API already condenses long play sessions, reusing that text for the panel looks like free work.

That text is the `compaction` block produced by threshold compaction, the beta Claude Messages API feature enabled with a `compact_20260112` edit and the `compact-2026-01-12` header. It should not be shown to end users. A summary can still contain confidential values, even when the summarization prompt says to leave them out, as the default prompt on Claude Opus 5.6 and Claude Sonnet 5.6 does.

The game should append the response, including the block, to `messages` so the conversation continues, while keeping the summary off the players' screens.